A mobile game studio's lead producer, Tomás, was told by his admin that Claude can now see the team's bug tracker. He has no idea what to type to find out whether that's true, and he doesn't want to compose an elaborate request just to test it.

Claude Tag needs only a short question that names one Jira issue by its key. In a channel where the **Jira & Confluence** connector is on, Tomás opens a new thread and sends a message of this form:

```text
@Claude can you read PROJ-123 from Jira?
```

`PROJ-123` stands in for an issue key, so he swaps in a key from a Jira project that the dedicated Atlassian account for Claude was added to. The connector can read whatever that account can read. Starting a fresh thread matters because new threads pick up the connector automatically.